# How to Start the Research Desk App Locally

The Research Desk is the SEC-filings workshop app for Claude Managed Agents in the `research-desk/` directory of anthropics/cwc-workshops. It is unmaintained sample code. These steps bring up its web console.

**1. Check the requirements.** You need Node.js 22+ and an Anthropic API key with Managed Agents access.

**2. Install, configure and run.**

```bash
npm install
cp .env.example .env.local        # set ANTHROPIC_API_KEY and EDGAR_IDENTITY
npm run dev                       # http://localhost:3100
```

**3. Know what the two variables do.** `ANTHROPIC_API_KEY` is one of the places the server looks for its credential. The server can also resolve a credential from `ANTHROPIC_AUTH_TOKEN` (`sk-ant-oat0…` bearer tokens), from Workload Identity Federation environment variables, or from an Anthropic CLI profile. Whichever is used, the browser never handles a key.

`EDGAR_IDENTITY` is a different kind of value. It is not a secret. The SEC requires a contact string on automated requests, and this variable supplies it. The app bakes the string into the agents' instructions at provision time.

**4. Provision once.** Open http://localhost:3100 and choose **Setup → Provision the desk**. This one-time step comes before the Scorecards and Desk tabs.

**5. Try the desk.** **Scorecards → Analyze NVDA** lets you watch a single analyst agent closely. The **Desk** tab is where you talk to the head of research, the agent that dispatches the analysts.